Setting `prefix_mismatch_behavior` to `"drop_block"` makes the Messages API discard thinking blocks invalidated by edits to the system prompt, tools, or earlier messages, rather than rejecting the Claude Fable 5.2 request. It is a beta control:

```text
Setting:     thinking.block_binding.prefix_mismatch_behavior
Value:       "drop_block"
Beta header: thinking-binding-controls-2026-08-01
```

Dropping has a price. When Anthropic tested the worst case, with earlier thinking dropped on each turn, Claude Fable 5.2 redid its thinking and consumed more output tokens. The size of the increase tracks how frequently the harness edits past turns, so measure output tokens on your tasks first.